**A full disk stopped being reported as an authentication failure**

Before release 0.3.301, a login refresh blocked by a full disk looked like a credentials problem in the TypeScript Claude Agent SDK, since it was reported as `authentication_failed` with status 401. Code that matches on those values no longer catches this case from 0.3.301 on. The release reported the same situation with `api_error_status` set to `null` and `error` set to `invalid_request`.